**Q: Adspirer Marketing Analytics seems to have two reporting skills that do the same thing. Is one redundant?**

No, they differ in scope. In the Adspirer Marketing Analytics plugin for Claude, `adspirer-analytics-cross-channel` builds blended cross-platform ad reports, showing spend, clicks, conversions, CPA (cost per acquisition), ROAS (return on ad spend) and trends by channel. By contrast, `adspirer-analytics-platform-reports` takes a single ad platform and reports on it in depth, at campaign, ad group, ad, keyword, search-term, audience or product level. A comparison of Google against Meta suits the cross-channel skill, while a keyword-level look inside one platform suits the platform-reports skill.